**`token_file` and Vault Agent**

`token_file` names a file from which a self-hosted Claude Managed Agents server gets its HashiCorp Vault token. It is the login method for every case that `approle` and `kubernetes` don't cover. Run Vault Agent beside the server, and have the agent write its token to the path that you set.

```yaml
secret_store:
  type: hashicorp_vault
  address: https://vault.internal:8200
  prefix: cma-server/prod/
  token_file: /run/vault/token
```

Set it alone, since the block takes exactly one login method.